**Starting tunnels from Claude Code**

Starting a tunnel from the user's own machine is an extra capability that a Claude marketplace plugin gains when it runs in Claude Code, according to its listing. More generally, that plugin handles endpoints whether they run on a laptop, on servers, in Kubernetes or across device fleets. This plugin is ngrok, which its listing describes as infrastructure for routing and securing traffic.